**Editing a custom role**

Editing a custom role on a Claude Enterprise plan starts in Organization settings > Roles. Click the role, update its name, groups, capabilities, permissions, connectors, or models as needed, and click "Save role." Every member in the groups assigned to the role is affected. Changes may take up to 15 minutes to take effect, and members may need to refresh their browser.